Sending every coding task to Claude Opus 5.5 at `high` effort solved 94.8% to 95.8% of them for $0.29 USD in Anthropic's measurements on its SWE-bench Pro subset. A cheaper sequence solved more: 96.4% to 97.5%, depending on which runs were paired, for about $0.17 USD. It began at `low` effort and applied `high` only to the tasks that had failed, an approach called escalation.